# Prompt Review: Asking Claude Cowork to Assess a Vendor

A procurement analyst submitted this draft prompt for a vendor risk review in Claude Cowork:

```
Look at this vendor's files and tell me about the risks.
```

**Comment 1: name the documents.** Listing the SOC 2 report, security questionnaire, DPA (data processing agreement) and MSA (master services agreement) together tells Claude to cross-read security evidence and contract terms. A control gap and a missing contract clause then surface as one finding instead of two reviews.

**Comment 2: state the criteria.** The draft gives no standard to score against. The phrase "against our risk framework" points Claude at the framework document in the working folder, so the tier and verdict reflect the company's thresholds for data sensitivity and access.

**Comment 3: ask for a decision.** "Tell me about the risks" invites observations that someone still has to interpret. A "clear go or no-go" plus "required mitigations with owners" gives procurement something to act on.

**Comment 4: require citations.** When each finding traces to a SOC 2 page or a DPA clause, security and legal can verify it without re-reading the packet.

Revised prompt:

```
Score this vendor's SOC 2, security questionnaire, DPA, and MSA against our risk framework. Write the review memo with a clear go or no-go and the required mitigations with owners. Cite the source document and section for every finding.
```

**Optional refinements.** Appending "flag anything you're not confident about" shows the analyst where to look first in the draft. Placing a memo the team likes in the folder lets Claude match its structure and voice.